**Self-hosted Agent Proxy and PR Steward's bundles**

A self-hosted Agent Proxy is the only route by which PR Steward can use a Claude Tag bundle when it runs in a self-hosted environment. A bundle is where you keep credentials for PR Steward, for example a private package registry login that its installs and tests on a pull request depend on. Turning on the bundle for PR Steward is required as well, but on self-hosted runners that switch isn't enough without the proxy.